Guessing the location of batch types by analogy with `Anthropic.Models.Files` leads a C# developer astray. The Files API types of Anthropic's C# SDK sit directly under `Anthropic.Models`, but the types for Claude's Batch API are one level deeper, beneath the messages namespace. Any C# file that works with the Batch API imports them from `Anthropic.Models.Messages.Batches`.

```csharp
// Batch API types
using Anthropic.Models.Messages.Batches;
```